**Scheduled tasks and subscription usage in Claude Code**

Cloud scheduled tasks in Claude Code, formerly routines, draw down your subscription usage the same way interactive sessions do. You can see current consumption at claude.ai/settings/usage. Hourly limits on starting runs exist separately from this usage. The feature is in research preview and is available on Pro, Max, Ultra, Team, and Enterprise plans.